**No manual paging when enumerating batches**

An inventory of every batch a team has in its Workspace takes only a `for` loop in Python, even though the Claude Message Batches API delivers that inventory page by page. The Anthropic SDK fetches the next page on its own as the loop advances, so no paging code has to be written. The loop runs over the list endpoint, reached as `client.messages.batches.list`.

```python
import anthropic

client = anthropic.Anthropic()
for batch in client.messages.batches.list(limit=20):
    print(batch.processing_status)
```